**Preparing for Claude Code 2.1.345 with Workforce Identity**

Developers who sign in to their organization from Claude Code in the terminal add a setup step for administrators who manage Claude Desktop on 3P's Workforce Identity configuration (Google Cloud's Agent Platform, formerly Vertex AI) from the Enterprise Admin Console. The step must be finished before those developers use Claude Code 2.1.345 or later. One exception exists: with `inferenceVertexWorkforceAuthFlow` set to `broker`, terminal users continue with their own Google Cloud credentials, and the step matters only where browser sign-in is allowed. The step is adding a second redirect URI.